**Q: Which analytics does the rebalance review run, and why is risk benchmarked to a model?**

Once the saved portfolio exists in the analytics platform, the portfolio-rebalance-review skill in Anthropic's Claude for Financial Advisors plugin runs the allocation, risk and scenario reads, plus the platform's fund-health read. It tells Claude to benchmark the risk read to the closest model that the allocation read returns. The benchmarked call returns tracking error and the active contribution behind it. According to the skill, this "turns an allocation difference into its impact rather than just naming it." Every resulting figure still follows the Step 2 rule that a drift, risk or concentration figure carries its governing reference.